`tool_schema_changed` fires on the Claude API when a date, refreshed token, live listing or version embedded in a tool description differs between requests, which breaks the prefix check on preserved `thinking` blocks. Prevent it by freezing each tool's text for the conversation and replaying the definitions exactly as sent. For a deliberate mid-conversation change, the `inline-tools-2026-09-15` beta lets you append a `tool_addition` carrying the new definition. Lacking that beta, the only way to offer changed text is a new tool name.